**Blocking requests when spend can't be verified**

*Claude apps gateway: can I reject traffic if the spend check can't reach Postgres?*

Yes. Set `enforcement.fail_closed_on_error: true` and the gateway fails closed. When Postgres is unreachable, or the spend query hits its two-second timeout, the gateway returns status `429` with error type `billing_error` and this message:

```text
spend limit unavailable
```

That response has no period, no reset time, and no `retry-after` header. The wording separates it from a developer who is really over a cap, whose message begins with `spend limit reached`. Without the setting, the Claude apps gateway fails open: the request proceeds, warnings are logged, and the `anthropic-ratelimit-unified-*` headers are left off the response.